A staffing agency owner types "Show companies hiring AI engineers this month" and does not say whether she means firms she already tracks or firms she has never seen. Common Room has two object types: `ProspectorCompany` for companies not yet in Common Room and `Organization` for companies already in the workspace. They have different filters and fields, since only `Organization` has signals and scores.

The Common Room plugin's prospect skill tells Claude to settle which type is in play before running a query. When a request could mean either, Claude is to ask:

> "Are you looking for net-new companies not yet in Common Room, or filtering accounts already in your workspace?"

The skill also says never to mix `ProspectorCompany` and `Organization` fields in one list.